**Q: Verify in the Code Modernization plugin shows a P0 rule as "named, not run". Can't I just remove the skip marker, or paste the rule id into a test, and be done?**

No. `/code-modernization:modernize-verify` is explicit that adding an id or dropping a skip marker proves nothing unless the test then runs and passes. A business rule, identified by an id such as `RULE-017`, is "named, not run" when only a skipped, pending or failing test names it. For P0 rules in that state, and for P0 rules that no test names at all, the test that pins each rule must run and pass. You write the test or enable it, keep its result file, and then run `modernize-verify` again.